A language-learning site built in PHP generates practice sentences with Claude. The company is moving these calls to Amazon Bedrock, and the developer assumes that replacing the client object is the whole job, leaving the model strings in the config file untouched.

Those strings need an edit as well. On Amazon Bedrock, model IDs take an `anthropic.` prefix. With `MantleClient`, the Bedrock client in the Anthropic PHP SDK, Claude Opus 5.5 is requested as `anthropic.claude-opus-5-5`:

```php
use Anthropic\Bedrock\MantleClient;

$client = new MantleClient(awsRegion: 'us-east-1');

$message = $client->messages->create(
    model: 'anthropic.claude-opus-5-5',
    maxTokens: 16000,
    messages: [
        ['role' => 'user', 'content' => 'Write five beginner Spanish sentences about food.'],
    ],
);
```

Adding the prefix does not make every model reachable: Claude Opus 5.6, Claude Sonnet 5.6, Claude Fable 5.2 and Claude Mythos 5.2 aren't on this client.